**`additionalContext` from `Stop`, `SubagentStop`, and `PostModelSwitch`**

`additionalContext` returned in `hookSpecificOutput` by a Claude Code `Stop` or `SubagentStop` hook appears at the end of the turn as non-error feedback. The conversation then continues, which gives Claude the chance to act on it. `PostModelSwitch`, the event that runs after the session's model changes, has different timing: its `additionalContext` arrives with the next request after the switch.